Short clips work fine, but asking a podcast network's agent for the word-by-word timing data of an entire season always fails. The transcription tool's own logs show that it answered successfully with about 11 MiB of data.

The size explains the failure. The network runs self-hosted Claude Managed Agents, and the transcription tool is offered through a Model Context Protocol (MCP) server, the kind of server that gives agents tools for other systems. The self-hosted server refuses any MCP response over 8 MiB. The model then reads an error instead of the tool's result, so none of the timing data reaches it.

The remedy lies in the tool: have it return less per call, such as a single episode. Staying under 8 MiB avoids the refusal, although long results are still shortened and the model might read only part of one.